`"updates"` is valid for `thinking.display` only when the request carries the beta `thinking-display-updates-2026-08-18`, passed in the form each platform uses. Otherwise it is rejected as an unknown `display` value. The beta runs on the Claude API, Claude Platform on AWS, Amazon Bedrock, Vertex AI and Microsoft Foundry. Its models are Claude Opus 5.5, Opus 5.6, Sonnet 5.5 (with adaptive thinking), Sonnet 5.6, Fable 5, Fable 5.1, Fable 5.2, Mythos 5.1 and Mythos 5.2.